**Q: I added "Smart Reports delegated admin" to our Team Leads role. That's all it takes, right?**

There's one more step. In Claude Enterprise, holding that permission through your own role doesn't define what a person can report on. Someone who manages smart reports access must go to **Analytics > Smart reports**, click **Manage access**, add each team lead, and choose their groups, departments, or cost centers. Nothing is saved for a person until a scope is chosen. Owners, Primary Owners, and custom roles with both the **Analytics** and **Identity & Access** permissions can do this.